**CreateCredential stores a secret; ListCredentials enumerates them**

CreateCredential is the Claude Managed Agents (beta) operation that puts a new secret into an existing vault. The secret is called a credential, and the vault is the container whose credentials Anthropic manages. Its request is a `POST` to the vault's `credentials` path. ListCredentials uses the very same path with `GET` and lists the credentials held by that vault.

```
POST /v1/vaults/{vault_id}/credentials   # CreateCredential
GET  /v1/vaults/{vault_id}/credentials   # ListCredentials
```